At a property-management company, a new leasing agent opens the office assistant and sees the maintenance manager's tools in place of her own. Stefan, the developer, finds that a caching proxy stored the first tool list it received and handed it to everyone, though the server tailors the list to each sign-in.

The Model Context Protocol (MCP) 2026-07-28 schema handles this with `cacheScope` in `ListToolsResult`, the result of `tools/list`. The server should send:

```json
"cacheScope": "private"
```

With this value, the response MAY be cached and reused only within the same authorization context. Caches MUST NOT be shared across authorization contexts, so a different access token, for example, requires a different cache. Caching is still allowed. Stefan's proxy has to keep the agent's entry apart from the manager's.